The task tracker that Claude built for Víctor's construction office works, but after a few days he notices a problem: late items look exactly like items that are on schedule, and he has to read every date to find trouble.

He does not have to start over. The tracker is an artifact, a piece of work Claude creates from a chat, and after Claude builds one the user can keep changing both the artifact and how it works by asking in the conversation. Víctor types:

"Add color-coded status labels to any task that's slipping or overdue."

He can continue with further requests in the same way as his needs become clearer, then share the tracker with his teammates. What he can make and share in Claude depends on his plan.